You approve a pending call in a Claude Managed Agents session that uses async tools (beta), and it runs even though the session can start no new calls. Meanwhile, scripts and calls that were already open can continue, and the list cost rises until they finish. Both behaviors belong to the rules for the cap of a session budget, which lets open work and allowed calls proceed.